**Google Cloud seems to offer Claude two ways, Google managed and Anthropic managed. Do I need a different model string for Opus 4.8 on each?**

No, one string covers both. Claude Models on Google Cloud identifies Claude Opus 4.8 as `claude-opus-4-8` whether you use the Google managed or the Anthropic managed offering. That same ID also applies on three more platforms:

- Claude API
- Microsoft Foundry
- Claude Platform on AWS

Amazon Bedrock is where the ID changes: it uses `anthropic.claude-opus-4-8`, or `global.anthropic.claude-opus-4-8` on bedrock-runtime. Don't confuse Claude Platform on AWS with Bedrock here, because Claude Platform on AWS takes the unprefixed `claude-opus-4-8`.